A backend developer named Tomás lost the original token that a colleague set up so Claude Code sessions could call the team's build service. He hopes to dig the value out of the audit history rather than ask for a new one.

That search will come up empty. The token lives in a Claude Code agent proxy credential, which holds the secrets the agent proxy injects into requests that Claude Code sessions send to approved external services. Every credential belongs to an agent proxy profile. The events for these credentials in the Compliance API feed (`GET /v1/compliance/activities`) carry only names and settings, never the secret material itself. Tomás can use a `ccr_agent_proxy_credential_created` event to learn the credential's `display_name`, `credential_type` and `profile_id`, which tells him what was configured and under which profile, but the token value has to come from somewhere else.